**Claude Code through an LLM gateway or custom base URL under the HIPAA configuration**

Claude Code run through an LLM gateway or a custom base URL stays available to members of a Claude Enterprise organization that has applied the HIPAA configuration, the organization setting that brings local Claude Code and Cowork sessions under Anthropic's Business Associate Agreement (BAA). Those gateway and custom-URL sessions do not get the configuration, and the BAA does not cover them. Members can use them, but they must keep protected health information (PHI) out of them.